Before letting analysts crunch survey files in Chat, a team lead asks IT two questions: can the commands Claude runs overwrite files elsewhere on a laptop, and are they cut off from the network?

In Claude Desktop on third-party (3P), those commands run in the advanced file analysis sandbox, and the two answers differ. The sandbox writes only inside the session directory, specifically to the conversation's `outputs/` directory, where Claude keeps the files it creates. A cleaned CSV or a chart lands there, and an analyst's other folders aren't written to.

The network answer depends on configuration. Commands in the sandbox can reach the hosts listed in the `allowedEgressHosts` setting, which makes sandbox network access one route by which conversation content can leave the device. IT should review that list before answering the second question.